**Q: I'm assuming I get to read and tweak the C&D draft in chat before anything is saved as a Word doc. Is that how the claude-for-legal skill works?**

Yes. The cease-desist skill in the ip-legal plugin of Anthropic's claude-for-legal repository instructs Claude to show the cease-and-desist draft as plain text in chat and iterate on it before writing the .docx to disk.

The in-chat preview ends with a closing note aimed at the reviewer. It says the text is a draft for attorney review, not a letter ready to send, and that "A licensed attorney reviews, edits, and takes professional responsibility before sending." It finishes with "Do not send this draft unreviewed." That note is appended to the chat preview only and is stripped from the .docx.